A developer who caches a long system prompt on the Claude API can check for cache hits by printing two usage numbers after each call. The Claude Go SDK exposes the pair on the response returned by `client.Messages.New`, under the names `resp.Usage.CacheCreationInputTokens` and `resp.Usage.CacheReadInputTokens`. These are the fields to inspect when verifying prompt caching.

```go
resp, err := client.Messages.New(context.Background(), params)
if err != nil {
    log.Fatal(err)
}
fmt.Println(resp.Usage.CacheCreationInputTokens, resp.Usage.CacheReadInputTokens)
```